**`.mcpb` files and a plugin's MCP config**

`.mcpb` files are bundled servers that the `mcpServers` field of a plugin's `plugin.json` can point to. The cowork-plugin-customizer skill in Anthropic's anthropics/knowledge-work-plugins repository covers the case where `mcpServers` points only to such files: it says to create a new `.mcp.json` at the plugin root for the MCP configuration.